**Handover note for the next owner of our scheduled agent jobs**

Our nightly jobs run on Claude Managed Agents through a scheduled deployment. Here is what you need to know about their spend caps.

*Where the caps come from.* The deployment carries a budget, and the platform copies it onto every session that the deployment fires. The deployment's budget can be cleared and re-added. A session budget follows stricter rules: it can be changed or removed, and removal is permanent.

*Why the cap and the invoice differ.* A budget is compared with list cost, the platform's running total at public list rates. List cost is not our contracted price. With a negotiated discount, a session still pauses when the list-price total reaches the cap, and the billed amount may be lower. Choose caps in list-price terms. The amount is written in cents, so `"1500"` is $15.00.

*When a job pauses.* You will see `idle` with `stop_reason: budget_reached`. To let it continue, raise the cap, and start the calculation from the session's reported `usage.list_cost`. Adding a small step to the old `max_list_cost` is risky, because consumed cost usually sits a fraction above the old cap at the pause and the new value must be strictly greater than it. For a $15.00 cap with $15.06 reported, adding five dollars of room gives `"2006"`. Work resumes automatically after the change.

*When the raise is refused anyway.* Check which models the session has used. If its usage has come to include a model with no list price, budget changes are rejected, and removing the budget with `budget: null` is how the session resumes. That session stays uncapped afterwards, since a removed session budget cannot be re-added.